**Question:** What happens if a budgeted session was created fine but later ends up using a model that has no public price? Can I bump the limit and carry on?

**Answer:** Bumping it won't work. Once a Claude Managed Agents (beta) session's usage includes a model with no list price, the budget can no longer measure spend. The session can pause with a `stop_reason` of `budget_reached`, and attempts to change the budget are rejected. To resume, remove the budget. In the Python SDK:

```python
unbudgeted_session = client.beta.sessions.update(session.id, budget=None)
print(unbudgeted_session.budget)  # None
```

Be aware that removal is one-way for a session: after this call, the session cannot be given a new budget, so it continues without a cap.